The `content` of a response can hold zero blocks when Claude ends its turn while an async tool call is running on the Claude Messages API. An async call is one that the application answered with `status: "running"` and will resolve later. A loop that appends each response to `messages` needs to test for this case, and it should not store a response that has no blocks.